**Q: New to Claude Managed Agents. When a session runs on my own infrastructure, what credential does the process executing it actually use?**

With self-hosted sandboxes (beta, header `managed-agents-2026-04-01`), sessions reach you as work items that are claimed from the environment's queue. A claimed item can include a `secret` field, spelled `Secret` in C# and Go. Anthropic issues that value for the one session the item belongs to.

If the item has a secret, the worker, meaning the process that runs the session, uses it to authenticate. The secret has a second job too: mounting memory stores requires it. Note the wording "can include": the worker authenticates this way when the secret is present on the item.